**Summarizing large expense records without loading them into Claude's context**

An expense tool can return several hundred line items per employee, each with receipt URLs, approval chains and merchant details. A Claude Cookbook example from November 24, 2025 handled such data for 8 engineers' Q3 spending without the raw records entering the context of `claude-sonnet-4-6`. The model's code did the fetching and totaling, then printed just three names over the $5,000 standard travel budget: Alice Chen, Carol White and Grace Taylor. This pattern, in which tools are called from code running in the code execution environment, is Programmatic Tool Calling on the Claude API.